The person who watches the cluster bill notices two things about the namespace that hosts Claude Managed Agents (CMA) sessions. Paused sandboxes from weeks ago are still there, and a morning burst of sessions provisions more at once than she would like.

`cma-dispatcher`, the CMA work-queue dispatcher for Kubernetes, has a flag for each:

```sh
cma-dispatcher -retention-days 14 -max-concurrent-handoffs 4
```

`-retention-days` deletes suspended sandboxes that have been idle longer than the given number of days. Its default is `0`, which turns the deletion off.

`-max-concurrent-handoffs` is the number of sessions provisioned at once. Its default of `0` does not mean unlimited: the dispatcher reads the replica count of the warm pool, and uses 8 when that read fails. An explicit value such as `4` replaces that lookup.